Reading every step's instructions up front wastes context and memory, so each file is opened only at the moment its step is about to run. Under this rule Claude leaves `references/01-research-protocols.md` unread until Step 1 executes. A companion rule forbids running several steps in parallel, and protocol development follows a fixed order: Step 2, then Step 3, then Step 4. The clinical-trial-protocol skill in the anthropics/healthcare repository on GitHub calls this approach lazy loading, applied on demand to its per-step subskill files.